Two colleagues compare notes. Priya asked Claude to end her session in a JetBrains IDE and it did, while Tom's terminal session, started with `--bare`, had no way to do so.

In the Claude Code CLI, the EndConversation tool shows up only when several conditions all hold. The session's model must be Claude Opus 4.8, Claude Sonnet 5, Claude Fable 5, or a later version of one of those families. The session must be an interactive terminal session; a `claude` session in an IDE's integrated terminal counts, and the JetBrains plugin runs it that way. It must not be a `--bare` session, since bare mode loads only shell and file tools.

Tom's flag explains his result. The provider matters too: Amazon Bedrock, Claude Platform on AWS, Google Cloud's Agent Platform, Microsoft Foundry, and cloud gateway sign-ins are excluded.